**`disable_parallel_tool_use` and computer use**

Set to `true` within `tool_choice`, `disable_parallel_tool_use` caps each of Claude's turns at one member `tool_use` block from the `computer_toolset_20260801` toolset. A member is a single desktop action such as `left_click` or `screenshot`. Without the cap, the toolset's calls often arrive several to a turn, which is called a batch action. The setting is intended for agent loops that can run only one action for each round trip to the Claude API.

```json
"disable_parallel_tool_use": true
```